**Waiting for a Message Batch to finish in Ruby**

*I've created a Message Batch with the Claude API Ruby SDK and have the `batch` object back. How do I make my program hold off until the work is done before it reads the answers?*

Poll the batch. Fetch its current state with `client.messages.batches.retrieve(batch.id)` and look at `processing_status`, which is `:ended` once processing has finished. One line covers it:

```ruby
sleep 60 until client.messages.batches.retrieve(batch.id).processing_status == :ended
```

This retrieves the batch, and if it hasn't ended, sleeps 60 seconds and checks again. The value is the Symbol `:ended`; the String `"ended"` never matches. A batch can take up to 24 hours, so the loop may run a long time. When it exits, read the output with `client.messages.batches.results_streaming(batch.id)`.